The Humantic AI plugin for Claude contains one connector and seven sales skills. The connector, also named Humantic AI, connects to `mcp.humantic.ai`. The skills that use it are `buyer-read`, `buying-committee`, `expansion-play`, `meeting-prep`, `prospecting`, `pursuit-plan` and `sales-email`. Humantic AI, Inc. makes the plugin, which is listed in the Claude marketplace as buyer intelligence for sellers.